`client.Beta.Agents.Update` is the Go SDK method, in the beta namespace, that updates a Claude Managed Agents agent. Its arguments are a context, the agent's ID and an `anthropic.BetaAgentUpdateParams` value. In the params, `Version` carries the agent's version, and it sits beside the field being changed, here `System`. The variable `agent` is the object returned earlier by `client.Beta.Agents.New`.

```go
updatedAgent, err := client.Beta.Agents.Update(ctx, agent.ID, anthropic.BetaAgentUpdateParams{
    Version: anthropic.Int(agent.Version),
    System:  anthropic.String("You are a helpful coding agent. Always write tests."),
})
```